Before it connects to anything, a Ruby chatbot client for Model Context Protocol (MCP) servers loads its libraries and reserves places for the objects it will use later. In the MCP tutorial for Ruby, the top of `client.rb` has `require "anthropic"`, `require "dotenv/load"`, `require "json"` and `require "mcp"`. The MCP client, the transport and the Anthropic client all begin empty:

```ruby
def initialize
  @mcp_client = nil
  @transport = nil
  @anthropic_client = nil
end
```

This constructor belongs to the class named `MCPClient`.